**Which search phrases does the earnings-analysis skill suggest for finding the latest earnings?**

Three web search patterns appear in the workflow of the earnings-analysis skill, which ships in the earnings-reviewer plugin of Anthropic's anthropics/financial-services repository:

- `[Company name] latest earnings results`
- `[Company name] most recent quarterly earnings`
- `[Ticker symbol] earnings latest quarter`

The bracketed parts are replaced with the company's name or its stock ticker. Filled-in examples from the workflow include "Nike latest earnings results" and "AAPL most recent quarterly earnings." The workflow tells Claude to search explicitly for "latest" or "most recent" and, if unsure about the result, to search again with different terms.